An expense-approval app shows its approve button only once the session goes idle. After the team adopts async tools, a payment sits unapproved while the session still appears busy, and the developer searches for a new status to handle.

Async tools in Claude Managed Agents (beta) add no status, stop reason or event type. They change the points at which a thread's status changes. A thread stays `running` while the agent responds, a script computes, or the server runs a call, and this holds even when another call waits on the developer. The session goes idle only when no thread is `running`.

The payment call can therefore be waiting for an answer while another script is still totaling receipts. An app that treats idle as the only sign of pending work will show its button late.